**`command` source plugins in Claude Code: when the command re-runs**

A `command` source is a plugin source type where Claude Code runs a command that prints a directory. That directory reflects the tool's state at the time the command ran, so these plugins don't wait for the marketplace auto-update pass. Claude Code runs the command again:

* Every time you install or update the plugin
* Once per session for each enabled command-sourced plugin, in the background, shortly after the session starts
* At startup or on `/reload-plugins`, when an enabled plugin's installed version is missing from the plugin cache

`CLAUDE_CODE_DISABLE_NONESSENTIAL_TRAFFIC` skips the last two.